**Briefing: what Anthropic learned from its GRC agents**

*Background.* Jason Clinton, Anthropic's Deputy CISO, reports that the observation he hears most from other CISOs is that boards ask them to move fast and governance makes security seem like the bottleneck. In his CISO guide to agentic AI he argues that it doesn't have to, and he points to Anthropic's Governance, Risk, and Compliance (GRC) teams, which run agents of their own.

*What the agents do.* His examples are security-questionnaire responses, and reading vendor questionnaire responses and subprocessor-change notifications to flag the ones Anthropic should object to.

*Lesson one: take the risk register first.* Systems that change faster than the governance process can document new risks cannot be governed by a register reviewed quarterly. Clinton recommends finding a way to automate it, possibly by integrating an agent with the security review process.

*Lesson two: understand who built the agents and why.* At Anthropic the builders were non-engineers, using Claude Code on an internal platform for hosting business apps. Clinton traces most shadow adoption, meaning use that bypasses security, to a slow sanctioned path that people route around. A compliance analyst who builds a needed tool where security can see it does not count as shadow adoption.

*Lesson three: human accountability is part of the workflow.* Deliberately accepting risk is an act performed by humans who have the authority to accept it. Where ISO 42001 or something like it is in place, with a live risk register and an executive risk council behind it, agent output has a destination: re-scores reach the people who can accept them, and flagged vendor terms reach the people who negotiate them. For holders of ISO 27001, Clinton says adding 42001 is often an incremental addition with the current auditor.